People who want to search, recap, and act on their Zoom meetings while working in Claude have a connector for that purpose in the Claude marketplace. Those three activities, finding meetings, summarizing what happened in them, and following through afterward, make up the tagline on its marketplace page. The connector is called Zoom for Claude, and its page on claude.com carries an "Add to Claude" button.